An engineer behind a court-schedule assistant runs `kubectl api-versions | grep agents.x-k8s.io` and gets `v1alpha1` and `v1beta1` back. The GKE cluster hit 1.37.2-gke.1325000 before self-hosted Claude Managed Agents finished its move to the Agent Sandbox `v1beta1` API.

That result means the stored versions need fixing, and the fix could make every object of a type unreadable. Ask Google Cloud support first, unless step 4 of the move (patching every object so it's stored as `v1beta1`) covered everything on 1.36.3-gke.1767000 or a later 1.36 version.

Begin with step 5 of the move, shown for one type:

```bash
kubectl patch crd sandboxes.agents.x-k8s.io --subresource=status \
  --type=merge -p '{"status":{"storedVersions":["v1beta1"]}}'
```

Repeat it for `sandboxclaims`, `sandboxtemplates`, and `sandboxwarmpools` under `extensions.agents.x-k8s.io`. List the versions until only `v1beta1` appears, then follow the fix for that result: a sandbox chart reinstall or an owner-reference update, depending on the environment.